**Adding context to examples in a Claude prompt**

Adding context to an example means explaining why the example's output is considered ideal. An input/output pair should not be left to stand alone in a prompt for Claude. The explanation helps Claude understand the reasoning behind good responses and not only their format. For a meal plan example, the context could say that the output gives detailed information on food choices and quantities and aligns with the athlete's goals and restrictions.